# How to set up a weekday project digest with Claude Tag

Claude Tag is Claude working in Slack, where it responds to messages that mention `@Claude`. These steps produce a digest, meaning a short status summary, that posts every weekday in a project channel.

**Step 1: See what the channel is connected to.** A connection gives Claude access to an outside tool from that channel. Post this message to list what is available:

```text
@Claude what can you access from this channel?
```

If a connection you want is missing, an admin can add it.

**Step 2: Decide on the sections.** Write the format into the prompt itself. Naming the parts, for instance what moved, what is blocked and what has gone untouched, makes each day's digest arrive in the same readable shape.

**Step 3: Put a number on staleness.** A phrase like "hasn't been touched in three days" gives a measurable threshold. Stalled work then surfaces by itself, and nobody's personal sense of what counts as stale has to decide the matter.

**Step 4: Send the scheduling message.** A single message in the project channel is enough to create the recurring digest:

```text
@Claude every weekday at 5pm, post a project digest: what moved today, what's blocked, and what hasn't been touched in three days.
```

This prompt carries the schedule (every weekday at 5pm), the three named sections and the three-day threshold in one sentence. Scheduled work can be listed or canceled later.